Claude Fable 5.2 and Claude Mythos 5.2 cost less per million tokens than Claude Fable 5.1 and Claude Mythos 5.1 in each of these categories:

| Per million tokens (USD) | 5.2 models | 5.1 models |
|---|---|---|
| Input | $8 | $10 |
| Output | $40 | $50 |
| Prompt cache reads | $0.20 | $0.25 |

The cache read prices apply to these models specifically, as that price varies by model. Both 5.2 models come with a 1M token context window by default and can produce up to 128k output tokens for each request.